When the files of an uploaded (custom) Agent Skill change, the way to publish the change on the Claude API is to create a new version of that Skill. You don't pick the version's identifier; it's generated automatically and has the form `skver_01AbCdEfGhIjKlMnOpQrStUv`. For Messages requests that should always run whichever version is newest, the setting is `"version": "latest"`, shown here in a Python entry for the `skills` list of the `container` parameter:

```python
{"type": "custom", "skill_id": "skill_01AbCdEfGhIjKlMnOpQrStUv", "version": "latest"}
```